**Q: What does the Claude API send back when the account is out of credits? I want to recognize it in my logs.**

Once the organization's credit balance is exhausted, requests return this message:

```text
Your credit balance is too low to access the Anthropic API. Please go to Plans & Billing to upgrade or purchase credits.
```

For a Claude Console organization linked to a Claude Max, Ultra, or Team plan, it means the monthly included API credits are spent and no purchased credits remain. You can wait for the next monthly credits, or purchase credits or enable auto-reload on the Console Billing page at `platform.claude.com/spending/billing`.